**Q: If I bump the token budget after a cutoff in PHP, does Claude pick up from the half-finished reply?**

With this pattern in the PHP SDK's beta tool runner, it retries the turn. Calling `setMessagesParams()` inside the loop skips the automatic append, so the truncated message is discarded and the next iteration retries with the larger budget.

```php
use Anthropic\Beta\Messages\BetaStopReason;

$maxTokenCeiling = 8192;

foreach ($runner as $message) {
    if ($message->stopReason === BetaStopReason::MAX_TOKENS->value) {
        $current = $runner->getParams()['maxTokens'];
        if ($current >= $maxTokenCeiling) {
            break;
        }
        $doubled = min($current * 2, $maxTokenCeiling);
        $runner->setMessagesParams(['maxTokens' => $doubled]);
    }
}
```

The comparison uses `->value` on `BetaStopReason::MAX_TOKENS`. The ceiling of 8192 is an example value: once `maxTokens` reaches it, the code breaks and accepts the truncated response, and `min()` keeps the doubling from going past it.